"Whose machine does the agent's shell actually run on?" asks a developer planning a subtitle-timing tool for a film distributor. She has to pick a setup before she estimates any server work.

In Claude Managed Agents, the answer is set by the environment's `config.type`:

- `"cloud"`: Anthropic runs the container in which tools execute.
- `"self_hosted"`: bash, file operations and code execute on infrastructure that she controls.

If she has no server to maintain, `"cloud"` fits. If the timing scripts need to run beside her existing media storage, `"self_hosted"` fits. Choosing it moves tool execution only. The agent loop remains on Anthropic's orchestration layer, and tool inputs and outputs still pass to Anthropic's control plane so that the model can read them. The `web_search` and `web_fetch` tools run on Anthropic's servers under both types.